Developers at a media company report that their Claude Code cloud sessions sit in the queue. The administrator opens the **Cloud environments** page, sees **Healthy**, and assumes the fleet is fine.

That status can lag behind reality in a Claude Code self-hosted environment, which is in public beta on Team and Enterprise plans. Some startup steps run after a runner registers with its environment, such as `--configure-git` and the Anthropic git proxy's credential setup. If one of those steps fails, the environment can go on listing that runner for a few minutes after its process has exited. The page can then read **Healthy** while no runner is picking up work.

When sessions stay queued in an environment that looks healthy, she should check whether her supervisor, the system that relaunches the process, is restarting the runner.